Transcripts that remain until you remove them, no zero data retention (ZDR) eligibility outside self-hosted Managed Agents under Legacy ZDR, and access only by request: these conditions apply when a Claude Managed Agents agent calls an MCP server under its own identity. The transcripts stay because sessions are stateful resources. Organizations ask for access through claude.com/form/workload-authorization-grants, and API requests carry `anthropic-beta: managed-agents-2026-04-01`. The Claude API beta that these terms describe is called workload authorization grants (WAG).